**Reading, changing or removing an existing Zoom webinar**

Once a Zoom webinar exists, three operations on it share a single REST API address, and the HTTP method selects the action. An update is sent with `PATCH`, a removal with `DELETE` and a lookup with `GET`. According to the REST API webinars reference of the Zoom plugin for Claude, a partner-built plugin in the anthropics/knowledge-work-plugins repository, that shared address is `/webinars/{webinarId}`, where the placeholder stands for the webinar's ID.

```bash
PATCH /webinars/{webinarId}
DELETE /webinars/{webinarId}
GET /webinars/{webinarId}
```